**New to MCP here. My client talks to a server over stdio. How do I tell it to drop one request?**

Send a notification. The stdio transport of the Model Context Protocol (MCP) has no per-request stream that you could close, so version 2026-07-28 of the specification says a client that wants to cancel MUST send `notifications/cancelled` referencing the ID of that request:

```json
{
  "jsonrpc": "2.0",
  "method": "notifications/cancelled",
  "params": {
    "requestId": "123",
    "reason": "User requested cancellation"
  }
}
```

Put your request's ID in `requestId`; the `reason` string is optional. This differs from Streamable HTTP, where a client cancels by closing the SSE response stream and sends no such notification.